A fitness-coaching app inserts today's date into its system prompt and trims old messages whenever it likes. The team plans to tighten how Claude's earlier thinking is validated but has no idea how much live traffic would be affected.

The Claude API can report this before anything is enforced. On September 14, 2026, with the `thinking-binding-controls-2026-08-01` beta header, `input_transformations` gained a second entry type, `thinking_mismatch_allowed`. Such an entry names a thinking block that failed the prefix check, which is sensitive to edits in `system`, `tools`, or earlier messages. The block nonetheless reached the model unchanged, because the API didn't enforce the check on that request.

The team sends the header and logs every `thinking_mismatch_allowed` entry. The log points to edits like the date insertion and the trimming. After dealing with them, the team enforces the check with `prefix_mismatch_behavior`.